**Avoiding failed requests while swapping in a new file version**

If an app deletes its old handbook PDF first, every Claude API request that still points to the old file ID starts failing with a 404 error. The safe sequence keeps a valid file behind each request at all times. Begin by uploading the revised handbook and saving the new ID it receives. Next, change the app's requests so that they send the new ID. Only after that should the old file be deleted. This upload, switch, delete order is how a file is replaced in the Files API, the Claude API's file storage.